A parser for exported Claude Data dashboards or Claude Motion films should skip over unknown types and unknown fields. Record formats in the export are app-specific and may change with no notice. The export in question comes from the Compliance API's Download Code Artifact Content endpoint, whose ZIP archive contains `files/_data.jsonl` with one JSON object per line. The values with the changeable format are the `collection`, `key` and `data` of each line whose `type` is `record`.